`usage.cache_creation_input_tokens` and `usage.cache_read_input_tokens` report prompt-cache activity in a Claude Messages API response. Both are nested in the response's `usage` object. When a request carries `cache_control`, the prompt caching marker, these two fields are the ones to inspect to confirm that it gets cache hits. With the JSON response of a cURL call captured in a shell variable, `jq` extracts them:

```bash
echo "$response" | jq -r '.usage.cache_creation_input_tokens'
echo "$response" | jq -r '.usage.cache_read_input_tokens'
```